**Q: I'm new to Zoom integrations. From the moment a user asks for a meeting until my app knows its latest state, what happens step by step in the design the Zoom plugin for Claude recommends?**

The Zoom plugin's "Meeting + Webhooks + OAuth Refresh Orchestration" guide gives this minimal flow:

```text
client request
  -> TokenBroker.getToken()
  -> POST /v2/users/{userId}/meetings
  -> persist meeting + idempotency key
  -> Zoom sends webhooks to your ingress
  -> verify signature
  -> enqueue event
  -> projection worker updates meeting state
```

Your app first obtains an access token from `TokenBroker`, a central token cache with a refresh lock, then creates the meeting over REST and saves it with an idempotency key. Zoom afterwards calls your webhook endpoint, the ingress. The ingress checks the signature and queues the event, and a separate projection worker applies it to the stored meeting state.